To choose a Claude model for summarizing lab equipment requests, a research software engineer tries a few requests on one model, different ones on another, and reads the output as it scrolls past. A week later nothing is left to compare.

An eval, a test that models take, needs stored answers before anything can be graded. She should run her prompt on every case, meaning an input with its expected answer, with each model she is testing, and save every answer to a file. In the Claude Academy demo recorded in August 2026, the Meridian extraction prompt ran on all 50 cases with Claude Haiku 4.5, Claude Sonnet 5, and Claude Opus 5. When an LLM judge, a second model that checks answers, grades them, she saves each verdict next to its answer. That lets her check the judge by hand later.